Volunteers maintaining an open-source knitting-pattern editor want Claude to log chart-rendering glitches in their repository. The maintainer's instructions say "use create_issue", and she has tried bolding and repeating that word to make the lookup dependable.

Emphasis is not what the line lacks. Her instructions form an Agent Skill, and the tool comes from an MCP (Model Context Protocol) server. A Skill should always refer to such a tool by its fully qualified name, `ServerName:tool_name`: the server's name, a colon, then the tool's name. Doing so avoids "tool not found" errors, since Claude might fail to locate a tool that is written without its prefix.

With a server named `GitHub`, her line becomes:

```markdown
Use the GitHub:create_issue tool to create issues.
```

She applies the same form to every other MCP tool that the Skill mentions.